A restricted compliance configuration, of which zero data retention is one example, limits what a Terraform apply can do with Claude Tag. The Claude Tag API, a beta for Claude Enterprise organizations only, refuses requests that set up a channel, attach a Bundle, or change a setting. Removal still works: the API removes a channel even while Claude is on in it. Don't change the `enabled` setting before removing the channel.